A reporter covering software jobs keeps hearing engineers describe setups where AI agents carry on building through the night with nobody supervising each step, and she wants the accepted name for it and whom to credit. The term is "dark factory." According to Anthropic's July 21, 2026 article "How Datadog built a 'universal machine tool' for Claude Code," Simon Willison popularized it. It means a software process where agents keep working without humans on the virtual factory floor.

In her story she should say that Willison popularized the phrase, since that is the credit the article gives him. For a concrete case she can point to Datadog, which has a dark factory for Helix, its Kafka-comparable streaming service. That factory relies on Temper, Datadog's kernel that verifies specifications written by agents and deploys the systems they describe.